Branding, layout and on-screen overlays for a video each have matching tools available to Claude. For branding there are `editing_apply_brand` and `editing_get_brand`, and for layout there are `editing_apply_smart_layout` and `editing_get_layout`. Overlay tools include `editing_add_lower_third`, `editing_add_text_overlay` and `editing_insert_overlay`, while `editing_get_captions_presets` is named for caption presets. These eight tools appear in the Claude marketplace listing for the Riverside connector, which connects Claude to Riverside's platform for creating videos and podcasts.